Personalized and interactive learning is where Anthropic expects new opportunities to appear, and it ties that expectation to a condition: Claude growing more capable. The forecast comes from the company's August 20, 2026 post, "Anthropic's approach to teaching and learning AI." Anthropic also expressed excitement about working in partnership with its users on what comes next. The product whose future it wants to shape with them is Claude Academy, its set of courses, tutorials and use cases on working with AI.